**Q: I closed the Claude Code session that built my artifact. I assumed only the original session could change the page, so do I have to rebuild it?**

There's no need to rebuild. An artifact (the live claude.ai page that Claude Code published for you) can be updated from a different session than the one that created it. You have two ways to point the new session at it. One is to give Claude the artifact's URL in your prompt:

```text
Update https://claude.ai/code/artifact/5fbea6f3-... with today's numbers.
```

The other is to run the `/artifacts` command in Claude Code and attach the artifact from the list it shows. After that, describe the revision you want, and Claude publishes to the existing URL.